Before a planning meeting, a product manager named Yuki needs the history of one recurring crash: when it first shipped, whether it is still trending and how many customers reported it. The `sentry-api` skill reference in Anthropic's claude-tag-plugins repository says that Sentry returns a single issue from this path, where `{org}` is the organization slug and `{issue_id}` is the issue's numeric ID:

```
GET /api/0/organizations/{org}/issues/{issue_id}/
```

The response includes `stats`, which holds 24h and 30d series, along with `firstRelease`, `lastRelease`, `activity` and `userReportCount`. Yuki reads the trend from `stats`, the releases involved from `firstRelease` and `lastRelease`, and the number of reports from `userReportCount`.

The same path also removes an issue when the method changes:

```
DELETE /api/0/organizations/{org}/issues/{issue_id}/
```

The reference marks this deletion as asynchronous.